**Planning an offboarding ticket: a customer wants out of Enterprise Frontier Safeguards on Bedrock. What do I change, and what breaks if I miss something?**

Do two things in order, whether the end customer is leaving Enterprise Frontier Safeguards (EFS) or has lost approval. First, change your code so that their requests to Claude on Amazon Bedrock go out without a project. Second, rerun the enrollment command with the opt-in flipped:

```bash
aws bedrock put-trusted-access-program-project-enrollment \
  --program-identifier anthropic-efs \
  --project-identifier "$PROJECT_ID" \
  --opt-in disabled \
  --region us-east-1
```

Any request that still names the project afterward can fail with a 400 error, so check every code path in step one. Tell the customer what changes for their data too: without EFS, Amazon stores and reviews their retained requests.